An agent that updates stock counts in a warehouse desktop application runs on executor code that cannot produce close-up images of the screen. The developer has considered adding a prompt line asking Claude never to request one.

A setting on the tool handles this directly. Computer use on the Claude API is requested through the computer toolset, `computer_toolset_20260801`, which is GA and needs no beta header. The toolset bundles 17 member tools, the individual actions such as `screenshot`, `left_click`, `type` and `zoom`. All 17 are on by default, `zoom` included, so a bare entry offers Claude every one of them.

An optional `configs` map on the `tools` entry turns members off, keyed by member name:

```json
{
  "type": "computer_toolset_20260801",
  "configs": {"zoom": {"enabled": false}}
}
```

With this entry `zoom` is disabled, and the other 16 members stay on.